**00-warmup ("Warmup — The Bridge")**

`00-warmup` is a breakout exercise in Anthropic's agent-sdk-workshop repository, titled "Warmup — The Bridge". It rebuilds the company-briefing agent from the workshop's guided demo. The task stays the same and so do the companies. What changes is the interface: the agent is assembled the breakout way, which means you choose tool categories, choose sub-agents and edit the system prompt yourself rather than flipping the guided demo's three booleans.